**Q: My mod adds rows to the conversation with `$.session.append`. What's the cleanest way to verify them in a test, and does it depend on my Claude Code version?**

Use `mock.session(on)` from the `claude-code/testing` kit, passing the `on` argument that your test function receives. It returns a mock session, and that object's `appended()` method lists the rows your mod added with `$.session.append`, oldest first.

```typescript
const session = mock.session(on)
// fire the events that make your mod append rows
const rows = session.appended()
```

The first item in the list is the earliest row the mod appended. Version does matter here: `mock.session` requires Claude Code v2.1.293 or later, so check the version on any machine that runs `claude plugin test` for your mod.